# Memo to the engineering leads: which Claude model each team should default to

Several teams have asked which Claude model to put in their configuration. Here is the policy, with list prices per million tokens (MTok).

| Model | ID | Input / MTok | Output / MTok |
| --- | --- | --- | --- |
| Claude Fable 5.2 | `claude-fable-5-2` | $8 | $40 |
| Claude Opus 5.6 | `claude-opus-5-6` | $4 | $20 |
| Claude Sonnet 5.6 | `claude-sonnet-5-6` | $2 | $10 |
| Claude Haiku 5.5 | `claude-haiku-5-5` | from $0.10 | from $0.50 |

Treat the Haiku 5.5 row as a floor, since both figures are starting prices.

**No clear preference?** Begin on Claude Opus 5.6. Anthropic recommends it as the first choice for most workloads, and it is built for complex projects such as long-running agentic coding and knowledge work.

**Routine features.** Claude Sonnet 5.6 covers everyday tasks and offers the best combination of speed and intelligence, at half the Opus 5.6 rate.

**Heavy traffic where users feel every delay.** Claude Haiku 5.5 is the fastest model and is meant for high-volume, latency-sensitive tasks.

**The hardest problems.** Claude Fable 5.2 is the most capable model and costs twice what Opus 5.6 does. Request it when the work involves demanding reasoning or long-horizon agentic work, or when you have run your evals (your own test suite for model output) on Opus 5.6 at higher effort and the results still fall short.

One general caveat applies to the top two rows: an organization that uses zero data retention should check the data retention requirements before it chooses Claude Opus 5.6 or Claude Fable 5.2.